**Can we get Cowork activity into our own observability stack?**

*We already run an OpenTelemetry collector. I looked through the plugin availability settings for an export option and found nothing.*

You can, through Monitoring. Monitoring for a Claude organization lets administrators export members' Cowork activity to the organization's OpenTelemetry collector. You didn't find it because it's controlled separately from plugin availability, the Team and Enterprise setting that decides which plugins members can use in claude.ai and Cowork. For a quick look at plugin and skill usage inside Claude itself, the **Inventory** tab of **Plugins & skills** (or the **Plugins** page) in **Organization settings** has a **Users (30d)** column.